**Q: We want a dashboard where clicking a model name filters the cost report to that model. Do I need a mapping table between the response names and the filter names?**

No mapping is needed. With `model` in `group_by[]`, the beta Get Cost By Dimension endpoint of the Claude API (`GET /v1/organizations/analytics/cost`) returns `group.model` in the same form that the `models[]` filter accepts, for example `claude-opus-5-5`. You can send the value straight back as `models[]=claude-opus-5-5`.

Plan for null values too. The field is null whenever `model` is absent from `group_by[]`. In a grouped report it can also be null on rows whose cost isn't attributed to a specific model, such as code execution or some flat fees, so the dashboard needs a label for that row.